**Two of our Claude Tag Bundles have similar objects when I compare them. Does that tell me they grant the same access?**

It tells you nothing about access. The Bundle object, `beta_claude_tag_bundle` on `beta/organization/claude_tag/bundles`, holds a Bundle's name, description, and instructions. The access that the Bundle grants isn't part of it, so two Bundles could match on all three and still differ in what they allow.

To compare access, read it separately. Repository access, for example, lives in two lists, `repositories` for write access and `read_only_repositories` for read-only access, and the Get Bundle Repositories request returns both. Keep in mind that the Claude Tag API is a beta and that only Claude Enterprise organizations can use it.